In a home-renovation estimator, the "add funds to continue" button sometimes fails to appear. The logs show the agent's thread ending with `end_turn`, yet the homeowner's next message is rejected with a 400 error.

The app is reading the wrong level of event. In Claude Managed Agents (beta, header `managed-agents-2026-04-01`), a session budget is a hard spend ceiling, and a thread's final model request can both cross that ceiling and complete its turn. The thread's `session.thread_status_idle` event then reports `end_turn`, while the session itself reports `budget_reached`. At the cap, events that would start new work, such as `user.message`, are rejected.

The button should be driven by the session-level `stop_reason`, which arrives on `session.status_idle`. When it is `budget_reached`, the app offers the top-up and updates the session with a higher `max_list_cost`, strictly greater than the list cost already consumed.